A marketing coordinator keeps a text file of her design preferences and pastes it into Claude at the start of every new webpage request, along with the same reference screenshots. Some days she forgets a paragraph and has to explain her standards all over again.

A Skill replaces that file. In Claude, a Skill can package visual references, successful examples and specific design preferences so that Claude applies established standards without her re-explaining them every time. She does not have to assemble it alone. She can ask Claude to help create a content design skill, which bundles her formatting preferences, aesthetic direction and quality standards into a reusable workflow. Her pasted notes, her screenshots and the pages that turned out well are the material to package in it.